Getting a refresh token from the beta feature signing in with Claude takes a setup step. An app created for sign-in begins with `openid`, `email` and `profile` enabled, and the developer must first open the app's **Permissions** tab and switch on **Offline access**. After that, the app can obtain a refresh token standing for its other requested scopes by also requesting `offline_access`.